**My coding agent on Claude Opus 4.7 should think harder but also watch its token spend. Is that one setting or two, and what headers are involved?**

Two separate controls, both added on Claude Opus 4.7 on April 16, 2026, with different header rules.

The first was the `xhigh` effort level, which sat between `high` and `max` and required no beta header. The second was task budgets, an advisory token budget for a full agentic loop. Task budgets launched in beta, so requests had to include the `task-budgets-2026-03-13` beta header.

A request that set only `xhigh` needed nothing extra, while one that used a task budget needed that header. The budget was advisory: Claude Opus 4.7 used it to prioritize work and finish gracefully.